An app that joins external Zoom meetings through the Zoom Meeting SDK for Web needs one of two kinds of authorization token, OBF or ZAK. This requirement is an authorization change dated March 2026, as flagged by zoom-meeting-sdk-web, a skill of the partner-built Zoom plugin in the anthropics/knowledge-work-plugins repository. In its list of common failure points for the embeddable Component View, the same skill includes "missing OBF/ZAK requirements for meetings outside the app account".